After helping with key setup for a Claude Platform project, an engineer at an architecture firm is asked to do the same for the firm's Claude Enterprise account. She reuses her old notes, which list what got encrypted and which features behaved differently, and assumes the list carries over.

It may not. With customer-managed encryption keys (CMEK), Anthropic encrypts certain data at rest with a key held in the customer's AWS KMS, Google Cloud KMS, or Azure Key Vault, and the product in use decides three things: what the key encrypts, what stays under Anthropic's key, and which features turn off or change. Coverage is described separately for Claude Platform, where she can look up a feature or a kind of data, and for Claude Enterprise, where she can look up a feature and see what users will notice. She checks the Claude Enterprise coverage before attaching anything.